Investment banking materials follow wording conventions: certain casual phrases have standard professional equivalents, some language patterns are avoided, and some phrasings are preferred. A single file in Anthropic's anthropics/financial-services repository on GitHub collects all three kinds of guidance. It sits under the pitch-agent plugin, inside the ib-check-deck skill, at `references/ib-terminology.md`, and its title is "IB Terminology Reference".